**Am I right that JPMorganChase's ops people use Claude Code too, and not just for writing features?**

Yes. Anthropic's article of November 9, 2026 said that infrastructure and operations teams at JPMorganChase used Claude Code for three kinds of work: monitoring, alerting and root cause analysis, which means tracing a problem back to what caused it. That use was one of several Anthropic described as the firm extended Claude to more employees.